A managing director's assistant has to book time for a presentation on the cybersecurity industry and asks the analyst what files will actually arrive. If the analyst uses the `sector-overview` skill from Anthropic's anthropics/financial-services repository, the output is a Word document or PowerPoint plus an Excel appendix with detailed company data. The document or deck contains the market overview and sizing, a competitive landscape map, a company comparison table, a valuation summary and key charts covering market growth, share trends and valuation history. The skill treats charts as essential and names three: a market size waterfall, a competitive positioning matrix and a valuation scatter plot. For a presentation the PowerPoint option fits, with the Excel file available for anyone who wants the company figures.